**I submitted a big Message Batch and my tracing backend got flooded with spans. I assumed batch jobs weren't traced. How do I stop this?**

Batch requests are traced. The Claude API emits `anthropic.messages.create` spans (the records of individual operations in a trace) for the requests in a Message Batch when it processes them, so a large batch can send many spans. With Full content, those spans also include the prompts and replies of the requests.

You can switch them off for one batch at the moment you create it. Send the batch's create request with a `traceparent` header whose sampled flag is off, and the API won't emit these spans for that batch.